**No reply after applying for free research credits**

An applicant whose request for free Claude API credits is not approved should expect neither a personal reply nor a stated reason from Anthropic. Application volume is the cause, since thousands of submissions sometimes arrive within one week. Anthropic reviews every entry, yet it may turn any of them down for any reason. These terms govern the External Researcher Access Program for AI safety and alignment researchers.